**Two questions about my custom Claude Code status line. Can it update on a timer? And can my command tell when I'm working inside a git worktree?**

Claude Code 2.1.97 (April 8, 2026) added support for both. The `refreshInterval` status line setting re-runs your status line command every N seconds, which gives you timed updates. For the worktree question, read `workspace.git_worktree` from the JSON input that Claude Code supplies to the status line. That field is set when the current directory is inside a linked git worktree. The notes for 2.1.98 (April 9, 2026) listed `workspace.git_worktree` as well, under the same condition.